A repository's `.claude/skills/` folder supplies custom skills to Claude Tag only in Slack threads that have that repository. Two steps make this happen: the repository is added to a bundle that applies to the channel, and users name the repository in the first message of the thread. For skills that should reach every channel in a workspace, or every channel in all of Slack, add them through a skills repository.